Every Monday, Priyanka's manager at a property firm asks for a history of the times their rolled-out agent was executed. She has been keeping that history in her own log file. Looking for something better in her Rust project, she finds the method that starts an execution but nothing beside it that lists past ones.

Those executions are Managed Agents deployment runs, and the Anthropic Rust SDK reads them through a separate beta accessor, `client.beta().deployment_runs()`, not under `client.beta().deployments()`.

```rust
// params: DeploymentRunListParams
client.beta().deployment_runs().list(params).await
```

`list(DeploymentRunListParams)` calls `GET /v1/deployment_runs` and returns `Page<BetaManagedAgentsDeploymentRun>`. For a single run, `retrieve(DeploymentRunRetrieveParams)` calls `GET /v1/deployment_runs/{deployment_run_id}` and returns `BetaManagedAgentsDeploymentRun`. Both paths are top-level, with no deployment ID in them.